**Q: As in-house employment counsel, I'd expect the worker-classification skill in the employment-legal plugin to check that a test is still current law rather than recite one. Is that what it's instructed to do?**

Yes, that is Step 2 of its workflow. Anthropic's skill tells Claude to research the currently operative classification test or tests for each jurisdiction and purpose identified at intake. Claude is to cite the controlling statute, regulation or case, note the effective date of each rule and whether it has been recently amended, and verify currency.

Uncertainty has its own instruction. When Claude is unsure about the current state of the law in any jurisdiction, it should flag the point for attorney verification and not state a test it hasn't confirmed.